**Keeping `is_error` false when Claude Code's auto mode couldn't check an action**

A `claude -p` run or an Agent SDK run can reach a `success` result even though auto mode was unable to check one of its actions. To keep that result's `is_error` field false, put `CLAUDE_CODE_DISABLE_UNCHECKED_ACTIONS_ERROR` with the value `1` in the environment that launches Claude Code, the only place it is read from. This needs Claude Code v2.1.337 or newer. Exit code 1 remains possible for `claude -p` with text or JSON output when the session never gets auto mode's safety check.

```powershell
$env:CLAUDE_CODE_DISABLE_UNCHECKED_ACTIONS_ERROR = "1"
```